**Our gateway ingests traces at `/ingest/spans`, not the standard `/v1/traces`. Can a Claude API telemetry destination post there?**

Yes, with `traces.endpoint_url`. It is the full URL of the traces endpoint for a collector that uses a path other than `/v1/traces`, and the Claude API posts to it exactly as given, appending nothing. On `POST /v1/organizations/telemetry_destinations`:

```json
{
  "endpoint_url": "https://gateway.example.com",
  "workspaces": { "type": "all" },
  "traces": {
    "endpoint_url": "https://gateway.example.com/ingest/spans"
  }
}
```

Any path is allowed, but the other rules for the destination's `endpoint_url` still apply: `https`, a hostname rather than an IP address, port 443 if a port is given, and no query string, fragment, or username and password. The URL must have the same scheme, host, and port as the destination's `endpoint_url`, and is at most 2,048 characters.